A subagent in Claude Code that stops producing stream events for too long is aborted, and its parent is told about the stall. Background subagents get two extra steps: the task is marked failed, and whatever partial result exists is attached. A subagent that keeps emitting events restarts the countdown each time. The length of the countdown comes from the environment variable `CLAUDE_ASYNC_AGENT_STALL_TIMEOUT_MS`, which the Python Agent SDK accepts in the `env` field of `ClaudeAgentOptions`.